A training coordinator who polls staff about Claude keeps a spreadsheet of when each questionnaire opened and ended, and she wants a script to fill it in for her.

Admin actions on in-app surveys are recorded in the Compliance API activity feed. `claude_survey_created` appears when an organization admin launches a survey to its chosen audience, opening it immediately or at a scheduled start time. `claude_survey_closed` appears when an admin closes it before its end date, which stops the collection of responses. `claude_survey_deleted` appears when an admin permanently deletes a closed survey together with every response collected for it.

```
GET /v1/compliance/activities?activity_types[]=claude_survey_created&activity_types[]=claude_survey_closed&activity_types[]=claude_survey_deleted
```

Her script cannot wait for a closing event on every survey. One that simply runs to its end date records no event, so those end dates have to come from elsewhere.